An operations specialist at a training company wants one tool that edits staff accounts and also changes scheduled meetings and webinars in Zoom. Before committing, she asks which of these Zoom's newer interface can both read and change.

The answer is in the entity table of the Zoom GraphQL API (Beta) reference, which ships with the partner-built Zoom plugin in Anthropic's knowledge-work-plugins repository. The table rates each entity for queries, which read data, and mutations, which change it. Users is the only entity with full support for both. Meetings and Webinars each have full query support, but their mutation support is listed as partial.

Her tool can read and change user accounts through GraphQL and can read meetings and webinars. For changes to meetings and webinars, she cannot assume every operation exists, because the reference notes that not all REST endpoints are available in GraphQL yet.